**Questions from a claude.ai administrator about MCP tunnels**

**Our staff want Claude to search the company's internal knowledge base. Its MCP server is private. Can this work?**
Yes, this is a typical job for an MCP tunnel. MCP stands for Model Context Protocol, and a tunnel gives Claude a way to reach an MCP server that sits inside a private network, such as the one in front of your knowledge base.

**Which product applies to employees who use claude.ai?**
Claude Enterprise. Its MCP tunnels are meant for the members of an organization who do their work in claude.ai.

**Who grants us access?**
Your Anthropic account team. Ask them for access to MCP tunnels in Claude Enterprise.

**I heard tunnels are a research preview. Does that describe our case?**
The research preview label belongs to MCP tunnels on Claude Platform. In Claude Enterprise, the feature is available.

**Will I have to ask the network team to open the firewall?**
No inbound rules are required. The tunnel's connections are started from within your network.

**Our developers may later want the same knowledge base in an app they build. Can they reuse our tunnel?**
They will need a separate one. You pick Claude Platform or Claude Enterprise based on where the server is going to be used, and using one server in both products takes access and a tunnel for each. The developers would request access to the Claude Platform research preview and set up a tunnel there.